The maker of a video-editing copilot has wrapped every editor command as a tool: trim, color grade, caption, export, and hundreds of effects. To avoid sending the whole list each time, she wrote a keyword matcher that guesses which commands a request needs. It often guesses wrong, leaving Claude without the right command.

The tool search tool on the Claude API can take over that job. It is built for large tool catalogs and lets Claude dynamically discover tools and load them on demand, so the choice of what to load moves from her matcher to Claude. When a user asks to stabilize a shaky clip, Claude can look for the relevant command at that point.

Tool search entered beta on November 24, 2025. Its beta header requirement ended on February 17, 2026, so she can adopt it without one.